**Quick check before I tell finance: once we link billing in Warp, our Anthropic commitment and all our credits cover everything, Warp subscription included?**

No, that overstates it in two ways. With Warp's linked billing, which is in beta, Anthropic bills you for the Claude usage in Warp, and you can pay for that usage from an existing Anthropic commitment or pay as you go. But Warp's Claude Marketplace listing states that some credits can't be used, and that any subscription Warp charges is billed separately. Linking is also conditional: it is available if Anthropic bills your Claude Platform organization directly, and that organization is the one you link in Warp.